**Q: For cleanup after a Managed Agents run with a mounted file, which of the two file IDs is my responsibility?**

The one you got back from the upload. Mounting a file into a Claude Managed Agents session leaves two files: the original, whose ID is `uploaded.id` from `client.beta.files.upload({ file })` in the TypeScript SDK, and a session-scoped copy made at session creation, whose ID appears as `session.resources[0].file_id`.

The session-scoped copy is garbage-collected with the session, so it needs no cleanup call from you. The original is not tied to the session's lifetime and stays until you delete it with `files.delete(uploaded.id)`. Hold on to `uploaded.id` if you plan to remove the original, since the ID on the session resource refers to the copy.